**Q: With alerts going down, I figured people at Carvana were also filing fewer issues after they brought in Claude Tag. Is that the case?**

The opposite happened. Anthropic's case study says that people at Carvana filed issues before Claude Tag, but raised far more of them after it was adopted. The stated reason is that they knew Claude Tag, the AI agent working in Carvana's Slack channels, would pick each issue up and carry it toward a fix. The case study presents this as a change beyond its two headline numbers: a 56% decline in alerts in the retail science channel, and a 65% cut in the wholesale platform team's time to reach an answer. It gives no count or percentage for the rise in issues raised.